**Q: During testing I pointed my Linked billing app at any domain I liked. Now it's In review and the Claude Console rejects my new redirect URI without even offering DNS verification. Bug?**

That's expected in the Claude Platform OAuth beta. For an app in testing, the Console checks for proven domains (ones whose control your organization has shown with a DNS record) only when you publish. Once the status is **In review**, the homepage and every non-local redirect URI must already be on your organization's proven domains. Otherwise the change is refused with no prompt to prove anything.

Local means `localhost`, `127.0.0.1`, or `[::1]`. To move to an unproven domain, wait for the review to finish.